**The double meaning of `workflow_run.error`**

`workflow_run.error` is a Claude Managed Agents session event with two possible readings. In one, the server is reporting an error of a workflow run. In the other, a start was refused, so the server declined to begin the run at all. A handler should allow for both instead of assuming that a run got under way. The run's `result` is delivered by a different event, `workflow_run.status_ended`, which the session emits when the run ends.